**Q: My MCP tool only does lookups. I can skip the destructive annotation and set just the read-only one, right?**

No, both are required. All Model Context Protocol (MCP) tools must declare both of these annotations:

- `readOnlyHint`: the tool only reads data.
- `destructiveHint`: the tool can modify or delete data.

The rule covers every tool, so your lookup tool declares `destructiveHint` as well as `readOnlyHint`. These tool hints are part of the security model for Claude connectors: Claude and users read them to understand what actions a tool can take. Both annotations are defined in the MCP specification's schema at modelcontextprotocol.io.